**Q: We run a big Claude classification job overnight and nobody reads the output until the next day. Any discount for not being in a hurry? Does quality drop?**

Use the Batch API on Claude Platform. It saves 50%, and it carries no quality cost. What you give up is immediacy: results arrive within 24 hours.

That makes it a match for work that can wait, such as your job, provided the people reading the output can tolerate the full 24-hour window. If they need results sooner than that, or someone is waiting on each reply, the Batch API doesn't fit. Anthropic counts batch processing among the free wins, the levers that cut spend without touching quality, alongside prompt caching and token trimming.